**How does having a BAA with Anthropic change where we can use EFS?**

With a Business Associate Agreement (BAA), two platforms are off the table for now: Enterprise Frontier Safeguards (EFS, in beta) is not currently available to you on Amazon Bedrock or on Claude Models on Google Cloud (Google managed).

A further rule applies when your company has Legacy Zero Data Retention (ZDR) in addition to the BAA. In that case, use EFS in a new organization. Do not confirm that your current organization is free of protected health information (PHI). That warning holds for both channels where you could give the confirmation: Anthropic's Verification Portal and your account team.